Assigning work, handling reports, assessing risk and controlling cost each map to one Anthropic API capability in an example from Anthropic's May 22, 2025 announcement. Costs stay down through extended prompt caching. Progress and risks are analyzed with the code execution tool, and relevant reports are uploaded through the Files API. Tasks are referenced and work is assigned in Asana by way of the MCP (Model Context Protocol) connector. Anthropic offered this hypothetical project management agent as an illustration of combining all four.